Support tickets at a printer-repair company range from "where is my invoice" to tangled fault reports. The developer plans a switch that turns the model's reasoning off for easy tickets and grants a fixed number of reasoning tokens for hard ones.

With Claude Sonnet 5.6, neither half of that plan fits. The model uses adaptive thinking, in which it decides for itself how much to think, and adaptive thinking is always on. The fixed allowance describes extended thinking, the manual `budget_tokens` mode, which belongs to earlier models.

The control on Claude Sonnet 5.6 is the effort parameter, which steers the depth of thinking. On the Claude API it defaults to `medium`, so a request that leaves it unset runs at that level. The developer can replace the on/off switch and the token allowance with an effort setting for each ticket type.